A couple of hours, spent on a plan and a fan-out, replaced migrations that once consumed many dev cycles at one startup, by its founder's account. His teardown example involved feature flags already released to everyone: an engineer calls a Claude skill to open a pull request removing each such flag along with its associated code, and the engineer then reviews the results. The account comes from Tanay Tandon of Commure, as quoted in "The Claude Code guide for startups," dated August 20, 2026.